**Q: My skill has a Python helper script and an `allowed-tools` line in its frontmatter. Will Claude for Government take it if I upload it on its own?**

Both will be rejected. When you add a skill on its own through the **Plugins** card in Claude for Government, the upload rejects content such as:

- Files outside a plugin package's accepted text formats, such as `.py` or `.sh` scripts
- Frontmatter fields such as `hooks` and `allowed-tools`
- `!` commands in `SKILL.md`

The accepted formats for skill files are `.md`, `.txt`, `.json`, `.yaml`, `.yml` and `.csv`. The **Add plugins** dialog says what to change. Remove the script and the field, then zip the folder that holds `SKILL.md` and upload that.